**Should I feed the client a dummy token behind our auth gateway?**

*All outbound traffic passes through a gateway that attaches the Google access token. My plan for Claude Models on Google Cloud (Anthropic managed) was a token function returning a placeholder string. Hacky?*

There's a dedicated setting. With `skip_auth` set, the SDK client sends no `Authorization` header, leaving the proxy to attach the token. The name varies by language:

* TypeScript and PHP: `skipAuth`
* Go: `SkipAuth`
* Java: `.skipAuth()`
* C#: `GoogleCloudClientOptions.SkipAuth`
* Rust: `.auth(Auth::None)`

Remove the placeholder function, because this setting can't be combined with credential options such as a token provider or a Google credentials object. The `ant` CLI has no way to skip authentication; it always gets a token from Application Default Credentials.